**Giving an LLM secure access to tools and data**

When a Large Language Model (LLM) needs to reach tools and data sources securely, the component that makes this possible is a server built on the Model Context Protocol, called an MCP server. Developers who want working demonstrations of the protocol's core features, or of how to use its SDKs, are served by one group in particular: the official MCP reference servers.